Knowing the total a Claude Enterprise organization spends does not explain what work the money supported. For the shape of the work, broken into workstreams and output types with list-price spend beside each, an admin uses a smart report, which Claude writes from sampled team sessions and which is off by default. For members' own words on their uses of Claude and its worth to them, the admin sends a survey. Evaluating an individual's performance or making employment decisions falls outside what smart reports are built for, and they shouldn't be used that way.